**Same endpoint for a chat upload and a project upload?**

*One PDF was attached to a chat message, another was uploaded to a project. Two different delete calls?*

One call type serves both. In the Compliance API for Claude Enterprise, Delete file handles chat files and project files alike. The separate endpoint you may be thinking of is Delete project document, which removes a single project document, identified by its ID. A project document is the plain-text kind of attachment, listed with `type` `project_doc`, while an uploaded PDF is a `project_file`. Both endpoints require the `delete:compliance_user_data` scope, and both delete permanently with no recovery window, though some related content can remain afterward.